Pointing a Claude Managed Agents session at its agent can be done with just the ID returned when the agent was created. Go code can't assign that string to `Agent` directly, because the Anthropic Go SDK types the field as a union, `anthropic.BetaSessionNewParamsAgentUnion`. The ID is wrapped by `anthropic.String` and placed in the union member named `OfString`. This form carries no version number.

```go
agentRef := anthropic.BetaSessionNewParamsAgentUnion{
    OfString: anthropic.String(agent.ID),
}
// used as Agent: agentRef in anthropic.BetaSessionNewParams
```